Fatima's scheduled job updates documentation with an agent. After an upgrade, a run that used to finish quietly threw an exception, although most of its work was done. One action along the way could not be reviewed by the automatic safety check.

Release 0.3.337 of the Claude Agent SDK for TypeScript changed this case. A run with an action that auto mode, the `auto` permission mode, could not check now ends with `is_error: true` and throws. The release also added `auto_mode_unchecked` to `permission_denials` entries for such actions, so Fatima can find the one involved.

She can catch the error and inspect `permission_denials`. If she prefers that these runs not end in an error, she opts out with:

```
CLAUDE_CODE_DISABLE_UNCHECKED_ACTIONS_ERROR=1
```